Dmitri's helpdesk tool builds each prompt by joining an employee's question with ticket text pulled from another system. He needs that assembled text delivered exactly as written.

In the Python Agent SDK, `verbatim_prompts=True` in `ClaudeAgentOptions` (default `False`) is meant for prompt text that includes content the end user didn't type. The SDK delivers every prompt as written by sending each user message with the `client_composed` field set to `True`.

```python
options = ClaudeAgentOptions(verbatim_prompts=True)
```

While the option is on, the SDK overwrites any `client_composed` value that he sets. If only some turns contain pulled-in text, he should leave the option off and set `"client_composed": True` on those individual streamed messages instead. The option requires Python Agent SDK 0.2.158 or later and Claude Code v2.1.248 or later. The CLI bundled with those SDK versions satisfies the Claude Code requirement.